For an internal architecture diagram of a game-studio bug-triage bot, a developer has drawn a database icon on the Claude side. He assumes that if the bot sends only new messages each turn, the earlier ones must be saved to a disk somewhere.

The bot uses message threads, a beta feature of the Messages API enabled with the `thread` parameter and the header `message-threads-2026-08-12`. A thread lets the API rebuild the conversation from the previous response `id` before calling the model.

The database icon is wrong. A thread's contents, meaning the conversation, the system prompt and the tools, are held in memory. They are encrypted under a server-managed key and are never written to durable storage. The diagram should show short-lived server memory, and the bot should keep its own copy of the conversation, since recovering from a `thread_not_found` error means sending everything again.